**I sell on Etsy and get visitors from Europe. Is there a Claude plugin that puts my listings into other languages?**

Yes. Translate Listings for Etsy is a plugin in the Claude marketplace built for reaching buyers abroad. It translates a listing's title, description and 13 tags and shows them side by side in German, French, Spanish and other languages. You can use it on a single listing or on many. The plugin also translates messages from buyers. According to its marketplace listing, you as the seller approve what goes to your shop.